MDM (device management) profiles that hold only app-behavior keys, such as `disableWslSessions`, got a narrower reach in Claude Desktop v18.19841.1 (2026-12-01). They began overriding user values, and server values in third-party deployments, only for the keys they set and for keys that could undo those. Values outside that group, such as an old proxy, started to apply. An administrator who wants an app-behavior key enforced has to add that key to the profile.